A greeting by name or a line with today's date looks harmless in a template, but it can cost a Claude API application its cached conversation. The prompt cache matches from the first byte onward, and one differing byte invalidates all content after it. Text near the front therefore does the most damage when it changes. That is the reason to keep the system prompt frozen: the current date, the active mode and the user's name stay out of `system` and are delivered further down, inside `messages`.